Export, Mode 5 of the integration-management skill in Anthropic's corporate-legal plugin, is what the skill calls "the shareable format" for its post-closing integration tracker. It names three suitable uses for the output: outside counsel, corporate development ("corp dev"), or a board integration update. The export itself is a flat CSV or a markdown table, produced with the `--export` flag.